**Error handling that no longer fires on a bad ID**

An integration may rely on an error to catch a wrong workspace or API key ID, as Claude's legacy Usage and Cost API raised one. That check stops triggering after migration: the unrecognized ID is accepted and selects no data. A model name with a spelling mistake is treated the same way in `models[]`. This is how filter lists behave in the beta Usage and Cost Analytics API, where a list holds 100 values at most.